`GET /v1/models` is the Claude API call that shows which models your organization can use. It helps when a request fails with a 404 on its model ID, because that error looks the same for a model that does not exist and for one your organization lacks access to. Compare the ID you sent with the models this call returns.

```http
GET /v1/models
```